Claude Quickstarts are deployable applications built with the Claude API. They are hosted on GitHub, in the repository at https://github.com/anthropics/claude-quickstarts. Among the learning resources that Anthropic lists for Claude Platform, Quickstarts are the entry that consists of applications: each one uses the API and is meant to be something a developer can deploy.